**New to the Claude Code extension for VS Code. When I approve a permission request, can I control whether that choice sticks for just this session or for my whole team?**

You can choose it from the request itself. In Claude Code 2.1.3, released January 9, 2026, the VSCode extension gained a clickable destination selector for permission requests. It let you decide where the resulting settings are saved, with four destinations:

- this project
- all projects
- shared with team
- session only

For your two cases, "session only" is the choice for the current session and "shared with team" is the choice for your teammates. The release note tagged this addition as a VSCode feature.